**Q: I'm new to resuming paused turns on the Claude API. I want to save the token to our database, resume later, and maybe tweak some parameters first. What should I check?**

That plan touches the request rules and limits of Resumable Messages, the beta feature of the Claude Messages API (beta header `resumption-2026-10-08`) that returns the token in `stop_details.resumption`. The rules cover:

- **Changeable fields:** which fields may differ between the requests of a turn. Check these before tweaking parameters.
- **Token lifetime:** this matters for how late you resume.
- **Token size:** this matters for your database column.
- **Stops with no token:** some responses give you nothing to save, for example when the resumption type is `unavailable`.

All four are on the Resumable Messages requests and limits page: https://platform.claude.com/docs/en/build-with-claude/resumption-requests